**New to the Claude SDK here. Where do I find types for the blocks that add or remove tools during a conversation?**

Look under `client.beta.messages`. Mid-conversation tool changes are a beta feature of the Claude API, and the SDKs type its two content blocks, `tool_addition` and `tool_removal`, on that beta namespace.

In Python you call `client.beta.messages.create(...)` and pass one of the feature's headers, for example `betas=["inline-tools-2026-09-15"]`; the alternative is `mid-conversation-tool-changes-2026-07-01`. The blocks themselves go in the content of a `{"role": "system", ...}` message appended to `messages[]`. Pick a supporting model such as `claude-opus-5-6`, because Claude Sonnet 5 does not have the feature.